Payroll-prep, a skill in Anthropic's small-business plugin, tells Claude which overtime rule to apply when totaling hours. The owner's stated rule comes first. When the owner has not given one, Claude uses the plain weekly-overtime default and says which rule it applied. The skill's reason is that overtime rules vary by state and by how the business classifies people, and an error there underpays someone.